**Opening a claim from a call row in html-plan**

A reader looking at a call tree in an html-plan page can tap a row and have the related claim open. The connection depends on a matching location. The call row ends in `@ path:line`, and a level-3 `doc-claim` (the level that shows the code) states the identical location in its `at` attribute.

```
~ <Composer/>                                  @ web/src/composer/Composer.tsx:41
```

```html
<doc-claim at="web/src/composer/Composer.tsx:41">…</doc-claim>
```

Such a claim can omit its `<p>`, in which case html-plan uses the name of the file as the claim text.